Running Claude Code inside a container, a VM or a remote environment from a TypeScript Agent SDK application means taking over how its process is launched. You write a function that takes a `SpawnOptions` argument, starts Claude Code in the place you want it, and returns a `SpawnedProcess`. That function goes in the `spawnClaudeCodeProcess` option of `query()`, which has no value unless you set one.

```typescript
// startOnRemoteHost: (options: SpawnOptions) => SpawnedProcess
const options = { spawnClaudeCodeProcess: startOnRemoteHost };
```